A declining or off-track metric shows in red, a flat one or one needing attention shows in yellow, and an improving or on-track one shows in green. The point of this color scheme is to let someone viewing a product dashboard judge the health of each metric at a glance. It is the "Visual status indicators" principle, one of seven dashboard design principles in the metrics-review skill of Anthropic's product-management plugin.